**Q: Newbie here. How often does a Claude coding agent actually produce more than 16k tokens in one turn?**

It's uncommon. Anthropic measured turn lengths in its internal repository-task runs, using a plain Claude API agent loop with the output cap set to 128,000 tokens. The share of turns longer than 16,384 tokens was 0.56% for Claude Opus 5.5 and 0.46% for Claude Fable 5.1. Claude Fable 5.2 went long more often, at 1.7%, or 303 of its 17,750 turns; that count includes turns from attempts that were canceled and rerun. Rare turns still mattered: when the cap was 16,384 tokens, a single turn reaching it ended the whole attempt in the Claude Opus 5.5 and Claude Fable 5.2 runs.